**Keeping Zoom OAuth tokens from leaking**

Writing a Zoom access token to a log leaks credentials, and saving one in the browser's localStorage is insecure. Both patterns are shown as mistakes:

```javascript
// DON'T: Store tokens in localStorage or log them
localStorage.setItem('zoom_token', token);  // INSECURE
console.log('Token:', accessToken);          // LEAKS CREDENTIALS
```

The recommended alternatives are encryption of tokens at rest and, for web apps, httpOnly secure cookies with settings such as `httpOnly: true, secure: true, sameSite: 'strict', maxAge: 3600000`. These rules come from the Zoom plugin's authentication-flows guide in Anthropic's knowledge-work-plugins repository.